`references/sector-seeds.md` is a reference file used by the S&P Global funding-digest skill when it picks seed companies for a sector. It carries ⚠️ warnings and alias notes for well-known companies that are subsidiaries, have been acquired, or require a specific legal name to resolve. For known alias mismatches, the file also supplies `company_id` values. The skill says to use those IDs directly if the brand name fails.